A sales engineer notices that Claude refuses to open one proposal and that a mail folder listing is missing several emails, although he can open all of them in Microsoft 365. His company is on Claude's Enterprise plan.

Blocked sensitivity labels explain the behavior. On Enterprise plans, Owners and Primary Owners can choose Microsoft Purview sensitivity labels to block. The Microsoft 365 connector for Claude then refuses content that carries a blocked label. It also refuses content whose label it can't determine, such as a password-protected file. Affected emails are left out of mail folder lists. The block concerns the connector only, so members can still open the content in Microsoft 365 itself.

To confirm the cause, the engineer asks an Owner or Primary Owner to look in Organization settings > Data and privacy, under Blocked sensitivity labels.